**How long a Bash command may run in the Python Agent SDK**

A foreground command in Claude Code is limited to 600000 ms by default, and a request for more is clamped. Background commands get more room on Claude Code v2.1.285 or later: 1800000 ms when no limit is given, and up to 7200000 ms unless the ceiling is raised. One input controls both cases, the `Bash` tool's `timeout`, whose meaning shifts to the background limit when `run_in_background` is true.

```python
{
    "command": "python3 server.py",
    "run_in_background": True,
    "timeout": 7200000,
}
```